Editing history that holds thinking blocks triggers `Invalid signature in thinking block` (HTTP 400) on the Claude API. Claude Opus 5.6, Sonnet 5.6, Fable 5.2 and Mythos 5.2 do this on all accounts; Claude Opus 5.5, Sonnet 5.5, Haiku 5.5, Fable 5.1 and Mythos 5.1 do it with preserved thinking. Applications can avoid edits through server-side context editing and summary-only compaction. They can also add `role: "system"` or tool-change messages mid-conversation, and use turn-scoped `clear_at` reminders without ever deleting them. Together these keep the transcript append-only.